A training specialist records short explainer videos for colleagues and wants to know precisely which video operations are available to her through Claude. The Webex Suite MCP, listed in the Claude marketplace as Webex for Claude, has five tools, or named operations, for Vidcast video content:

```
vidcast-get-video-highlights
vidcast-get-video-transcript
vidcast-list-my-videos
vidcast-list-shared-with-me
vidcast-search-videos
```

The names line up with what the listing describes for Vidcast: browsing one's own videos, finding content shared by others, searching across org-wide Vidcasts, and getting transcripts or highlights from any video. She asks for these in plain language, as in the listing's example "Find Vidcast videos about the new product onboarding."